Guessing a person's department from their email address is how a board game publisher decides which screening rules apply to a Claude request, and the guesses are often wrong.

Inference hooks, available only to Claude Enterprise organizations, already send group membership to the AI security server, the service that answers each request with allow or deny. The field `actor.groups` is a list with one object per group, each giving its `name`. It covers groups created in claude.ai and groups provisioned by the identity provider. An empty list means the user is in none, while null or absent means unknown and needs a default policy.

```python
groups = frame["actor"].get("groups")
if groups is not None:
    is_playtester = any(g["name"] == "Playtesters" for g in groups)
```

Names are not unique or permanent. This rule applies to every group called "Playtesters," and it stops applying to a group once that group is renamed.